**Redirect host for MCP OAuth in Claude Desktop on 3P: `localhost` or the IP?**

Both are valid values. For a `managedMcpServers` entry that uses your own OAuth client (the Bring your own client option), `oauth.callbackHost` is an enum with exactly two choices: `127.0.0.1` and `localhost`.

Look at the redirect URI registered with your identity provider before choosing. Use `localhost` only if that registered URI specifies it. If it doesn't, `127.0.0.1` is the other option. The setting takes only the host, and the port is handled separately by `oauth.callbackPort`.